**I manage a sales team and I'm new to Claude connectors. If I add Attention, can I just ask in plain language about calls my whole team had, or do I need to learn some query syntax?**

You can ask in plain language. Attention's listing in the Claude marketplace says the connector works "all through natural language," and it names five things you can do that way. You can query call transcripts across your team, and you can surface objections and trends in those conversations. You can also review scorecards, analyze deal health, and create shareable snippets. A manager might ask Claude which objections have been coming up across the team's calls, then ask it to create a snippet to share.